The `text` field of `TextResourceContents` in the Model Context Protocol (MCP), schema version 2026-07-28, comes with a restriction: it must only be set if the item can actually be represented as text, and binary data does not qualify. Binary items use a different type, `BlobResourceContents`, whose `blob` field is a base64-encoded string representing the binary data of the item.

```ts
interface BlobResourceContents {
  uri: string;
  mimeType?: string;
  _meta?: MetaObject;
  blob: string;
}
```